Release day is near for Samir, a QA engineer at an insurance software vendor, and he wants to know whether the development and production databases have drifted apart. His SAP HANA connection in Claude Code is set up, but he has not memorized any commands and doesn't know what to type.

With the SAP HANA CLI plugin, users ask Claude in natural language once credentials are configured. The plugin's Claude marketplace listing includes his exact case, "Compare schemas between DEV and PROD". Its other examples show the range:

- "What tables exist in my HANA database?"
- "Show me the most expensive SQL statements"
- "Export the PRODUCTS table to CSV"
- "Profile data quality for the ORDERS table"
- "List all user privileges and run a security audit"
- "Check system health and memory usage"
- "Generate a CDS entity definition for my table"